# Design note: displaying an MCP server's UI resource

**Goal.** Our host application, built on the TypeScript Agent SDK, shows the interface that a connected MCP server publishes for one of its tools. We fetch it with `readMcpResource()`, which relays the server's `resources/read` result.

**Availability.** The method needs TypeScript Agent SDK v0.3.280 or later. We enable the feature only when `capabilities` on the init message includes `mcp_read_resource_v1`.

**Inputs.** The method takes two values: the server's name exactly as `mcpServerStatus()` reports it, and a `ui://` URI. We take the URI from the `ui.resourceUri` that a tool declares in its `_meta`. Three cases make the call reject, and each needs an error path: a URI with any other scheme, an SDK MCP server that our application hosts itself, and a server that isn't connected.

**Output.**

```typescript
type SDKControlMcpReadResourceResponse = {
  contents: {
    uri: string;
    mimeType?: string;
    text?: string;
    blob?: string;
    _meta?: Record<string, unknown>;
  }[];
};
```

Every element of `contents` is one content item from the server. Binary items carry base64 data in `blob`. An MCP Apps server places the resource's `ui.csp` and `ui.permissions` in the entry's `_meta`, so we read them there. Keys in `_meta` that start with `com.anthropic/` are reserved for Claude Code and are removed from the result, so the renderer must not look for them.

**Rendering.** The contents are HTML from a third party and are untrusted. We render them in a sandbox.